Should the camera and microphone switch on the moment a customer taps the call button, or later? Tomás, who maintains an Android app for remote appliance-repair consultations, has to decide. The Zoom plugin for Claude, which is partner-built and kept in the anthropics/knowledge-work-plugins repository, answers in the notes to its Android Video SDK join pattern: "Start local media after join success." Local media here means the app's own video and audio. The plugin's example puts both calls below the test of the join result, with video first and audio second:

```kotlin
val joinResult = videoSdk.joinSession(
  sessionName = sessionName,
  userName = userName,
  token = token
)
check(joinResult.isSuccess) { "Join failed" }

videoHelper.startVideo()
audioHelper.startAudio()
```

Placed there, `videoHelper.startVideo()` and `audioHelper.startAudio()` run only when the join has passed its check. Tomás moves his media calls out of the button's first step and below that check.